# Decision Guide: Which File Holds This Setting in Claude Desktop on 3P?

Claude Desktop on third-party (3P) splits configuration, preferences, and sign-ins across its application-data directory (on macOS, `~/Library/Application Support/Claude-3p/`). Start from where the value came from.

**Was it entered in the in-app configuration window?** Look in `configLibrary/`, the folder for locally authored configuration. API keys in those files are encrypted where the app can use the device's secure storage. A managed profile can replace this configuration, so check for one before treating these files as the settings in effect.

**Is it a personal preference?** The locale, the memory toggle, and the text under **Instructions for Claude** are examples of what `local-agent-mode-sessions/.../cowork_account_settings.json` records. In Claude Desktop 20.3155.0 or later, the same file stores the name that the user wants Claude to call them, and `local-agent-mode-sessions/.../cowork_profile_photos.json` stores the photo chosen under **Settings > Account**.

**Is it something Claude remembers?** The toggle and the memory itself are in separate places. Memory is in `local-agent-mode-sessions/.../memory/`, which has a `CLAUDE.md` instructions file and a `memory/` subdirectory. That subdirectory contains Markdown notes that Claude writes about the user's preferences, projects, and feedback.

**Is it a sign-in to a plugin server?** On Windows and Linux, sign-ins made outside **Code** go into a `.credentials.json` file under `plugin-mcp-auth/` and `connectors/*/plugin-mcp/`.

**Is it about how the window looks?** Window layout, recent folders, and similar UI preferences belong to `IndexedDB/`, `Local Storage/`, and `Session Storage/`. These folders hold more than layout: typed but unsent messages are there too, possibly with their attached files.